The clinical-trial-protocol skill in Anthropic's anthropics/healthcare repository describes, in its guidance for protocol Section 10.4, how stored biospecimens (blood, tissue and other samples) may be used. Specimens are coded or deidentified. The future research is unspecified at the time and may include genetic/genomic research, biomarker discovery or other exploratory work. Specimens may be shared with academic or commercial researchers, and commercial use is possible with no financial benefit to the participant. Results are not returned to participants unless they are clinically actionable and the institutional review board (IRB) has approved.